**Q: I'm new to this and a bit worried about first-time users. When someone shows up and their memory store has nothing in it yet, what does the agent actually do?**

The Claude Cookbook example of April 24, 2026 shows this case for Claude Managed Agents memory stores (public beta), with Python code that defaults to `claude-sonnet-4-6`. The store was attached with instructions to check it at the start of every conversation and update it on learning something new.

On the first visit, the customer mentioned a size medium, vegan leather only, a budget usually under $200, and a love of earth tones. The agent checked the empty store with its bash tool:

```bash
cat /mnt/memory/shopper-preferences 2>/dev/null || echo "No file found"
```

It found nothing, then used its write tool to save the size, budget, material and color preferences in `/mnt/memory/shopper-preferences/preferences.md`. After saving, it recommended jackets.